**Q: Does the age of a workspace change anything about where Claude Platform on AWS runs my requests? We have some old ones and some new ones.**

It does, and the dividing line is September 18, 2026, 00:00 UTC. As a rule, Anthropic uses AWS infrastructure on Claude Platform on AWS for processing API requests, running model inference and storing workspace content such as prompts, outputs, files, Skills and batches. For a workspace created before that moment, Anthropic might handle requests, keep data and run inference outside AWS.

Old or new, the underlying subservices might change without notice. To pin inference to a specific geography, set the `inference_geo` parameter. It is a per-request parameter, so include it on each request where the geography matters.